**A "thinking off" toggle in an app that targets Claude Sonnet 5.6**

An app setting that lets users turn reasoning off has nothing to map to on Claude Sonnet 5.6, and the same holds for Claude Opus 5.6 and Claude Opus 5.5. The Claude API answers a request to disable thinking on these three models with a 400 at every effort level, and capping thinking with a token budget draws a 400 as well. Rather than emitting `"thinking": {"type": "disabled"}`, the client should drop the `thinking` field or send the equivalent value, `{"type": "adaptive"}`.